**`client.organization().academy().enrollments()` in the Anthropic Rust SDK**

`client.organization().academy().enrollments()` is the Anthropic Rust SDK resource for an organization's academy enrollments. Only one method exists on it, `list(EnrollmentListParams)`. Calling it sends `GET /v1/organizations/academy/enrollments`, a path with no ID segments, and awaiting the call returns `Page<AcademyEnrollment>`, a page of `AcademyEnrollment` items.

```rust
// params: EnrollmentListParams
client.organization().academy().enrollments().list(params).await
```